**Q: I'm writing the event loop for an agent created with `anthropic_beta_bedrock_agent`. When the server wants confirmation for one of my custom tools, what do I send, and in what order?**

Confirmation comes first and the result second. For a `tools.custom` entry of that Anthropic Terraform provider resource, a Managed Agents agent on Amazon Bedrock, the server's decision appears in `evaluated_permission` on the call's `agent.custom_tool_use` event.

When the decision is ask, the client first answers with `user.tool_confirmation`, naming the event id. If the client allowed the call in that answer, it then runs the tool and sends `user.custom_tool_result` for the same id. Running the tool and sending its result both depend on the client having allowed the call.